# Briefing: Supermetrics Marketing Analytics for Claude

**What it is.** Supermetrics Marketing Analytics is a plugin listed in the Claude marketplace, where an "Add to Claude" button adds it to Claude. Its purpose is to analyze and manage ad campaigns and social media. The analytics it covers span PPC (pay-per-click advertising), SEO (search engine optimization), ecommerce and social media.

**What it claims to do.** According to its marketplace listing, users can query data, analyze performance and manage ad campaigns across 200+ platforms. Six areas fall within that scope: advertising, analytics, social media, CRM (customer relationship management), ecommerce and email marketing.

**Named platforms.** Out of the 200+, the listing names these as supported:

- Google Ads, Google Analytics, Google Business Profile, Google Search Console and YouTube
- Facebook Ads (Meta Ads) and Instagram
- TikTok, LinkedIn, Pinterest and Snapchat
- Amazon Ads and Microsoft Advertising (Bing)
- Shopify, Klaviyo, HubSpot and Salesforce

**Account requirement.** The listing states, "No existing Supermetrics account needed." By that claim, a person who is not already a Supermetrics customer can still use the plugin.

**Sharing results.** The listing also says that users can share live dashboards that Claude generates, so the output of an analysis can be passed on to other people.